# Briefing: what an MCPB v0.4 manifest enforces

**Subject.** An MCPB bundle is a local stdio MCP server shipped with its runtime, and its manifest follows schema v0.4. The format is described in `manifest-schema.md`, a reference file of the `build-mcpb` skill in the `mcp-server-dev` plugin (GitHub repository anthropics/claude-plugins-official). That file is validated against `github.com/anthropics/mcpb/schemas/mcpb-manifest-v0.4.schema.json`.

**Gates at install time.** The `compatibility` block carries three requirements. `claude_desktop` takes a semver range such as `">=1.0.0"` and blocks installation on an older host. `platforms` is an operating system allowlist drawn from `["darwin", "win32", "linux"]`. `runtimes` names required versions, for instance `{"node": ">=20"}` or `{"python": ">=3.11"}`.

Install-time settings in `user_config` add another gate: a field whose `required` property is `true` holds up the install until the user fills it. Related optional properties shape the input. `default` pre-fills a value and supports `${HOME}`, `multiple` set to `true` accepts an array of values, and `min` and `max` bound fields of `type: "number"`.

**Display only.** The optional `tools` and `prompts` lists are declarations for the marketplace and have no enforcement at runtime. A server whose tools or prompts are dynamic, and therefore cannot be listed statically, signals this with `tools_generated` or `prompts_generated` set to `true`.

**Not covered at all.** The manifest has no `permissions` block, so it offers no scoping of filesystem, network or process access. The server has full user privileges, and any boundary must be enforced by its tool handlers. The skill's `local-security.md` covers that work.